Priya leads a small team that builds a scheduling assistant for a music school on the Claude API. Teachers keep asking for new abilities, and she has been budgeting a rewrite of the Python conversation code for each one.

That rewrite isn't needed once the core tool-handling infrastructure exists. Tools are functions that Claude can ask the application to run, and the Claude Academy course "Building with the Claude API" adds them in a modular way. The conversation loop, `run_conversation`, and the router, `run_tool`, keep their structure. For each new ability, the team writes the function, defines its schema, adds that schema to the tools list in `run_conversation`, and adds one case in `run_tool`. Each new tool plugs into the existing conversation flow and tool-handling logic, so the assistant gains capabilities without any restructuring of existing code.